`contact_center_outbound_campaign_contactlist:read:admin` is the Zoom classic OAuth scope associated with two APIs, Get a campaign contact list and List campaign contact lists. Its write counterpart, `contact_center_outbound_campaign_contactlist:write:admin`, is associated with Create a campaign contact list, Update a campaign contact list and Remove a campaign contact list. Both entries appear among the contact center scopes in the Zoom plugin's classic scopes reference in anthropics/knowledge-work-plugins.